The last counterparty consent named in the purchase agreement has just arrived, and Daniel, general counsel at a private company, wonders whether recording it will also show that the wider obligation is now satisfied.

A manual update in Mode 4 of the integration-management skill, part of Anthropic's corporate-legal plugin, covers this. He runs `/corporate-legal:integration-management --update` and says what happened in plain words, in the style of the skill's own example: "We got the Salesforce consent. Mark it obtained, assigned to [name], date today."

The skill instructs Claude to do three things: update the relevant tracker entry, recalculate any downstream status, and show what changed. The recalculation answers Daniel's question. Tier 1 holds the Required Consents, the ones named in the purchase agreement's schedule. If all tier 1 consents are now obtained, Claude is told to flag the purchase agreement obligation as met.